A technical writer likes mnemonic keys, so he plans to put "insert a line" on Ctrl+I and "make the editor open" on Ctrl+M in Claude Code. Before editing `~/.claude/keybindings.json`, he notices that Ctrl+I behaves like Tab and Ctrl+M behaves like Enter.

Both keys are reserved shortcuts, which Claude Code does not let anyone rebind. Claude Code always receives Ctrl+M as Enter, Ctrl+I as Tab, and Ctrl+[ as Escape. One version condition applies to the last of these: in terminals that use the Kitty keyboard protocol, receiving Ctrl+[ as Escape requires Claude Code v2.1.242 or later.

An unreserved key solves his problem. This block opens the external editor with Ctrl+E in the main chat input:

```json
{
  "bindings": [
    {
      "context": "Chat",
      "bindings": {
        "ctrl+e": "chat:externalEditor"
      }
    }
  ]
}
```